**After years of handing tickets to senior support, I still watch them redo checks I already ran. What does Anthropic's triage guidance say should go in the handoff notes?**

The ticket-triage skill in Anthropic's customer-support plugin covers this in two of its best practices. One advises writing internal notes that help the next person pick up context quickly. The other says to include what has already been checked or ruled out, and its stated purpose is to avoid duplicate investigation. A handoff note should therefore record the dead ends along with the open questions. If you searched for similar tickets and documented known issues and found no match, writing that down keeps the next person from repeating the same search.